`get_organisation_financial_year` returns a Xero organisation's year end, according to the Connector Query Guide of the tax-season-organizer skill in Anthropic's small-business plugin. The skill's Xero quarterly path was built for a US organisation on a calendar year. A year end that does not follow the calendar changes which months "YTD" (year to date) covers, so Claude is told to resolve the dates once and say which basis the estimate is on.